**`ANTHROPIC_MODEL` and `--model` in Claude Code**

`ANTHROPIC_MODEL` is an environment variable that overrides Claude Code's `model` setting regardless of which file set it, and the `--model` flag overrides both for a session. They illustrate a wider rule: some settings keys have a command line flag or environment variable that takes priority, decided key by key. To restore the value from your settings, unset the variable or drop the flag. Whether that brings your value back depends on the key.